# Design Note: A Transcript Store for Preserved Thinking

**Context.** Our agent calls the Claude API on models with preserved thinking, where replayed `thinking` blocks are checked against the conversation that preceded them and against the prior thinking block. The transcript store decides what gets replayed, so it follows four rules.

**Rule 1: the wire JSON is the record.** We persist messages as they crossed the wire and send them back from that record. Domain objects are never turned back into messages. A round trip through `from_dict`/`to_dict`, a JSON re-encode or a `.strip()` can alter whitespace, number formatting, keys or text across many blocks, which the API diagnoses as `reserialized` with kind `blocks_modified`.

**Rule 2: system messages belong to the transcript.** Any `role: "system"` message appended mid-conversation is saved in position and replayed verbatim, for sub-agent transcripts as well. A store that regenerates one causes `system_block_rerendered`; a store that omits several causes `system_blocks_stripped`.

**Rule 3: every block survives storage.** The serializer keeps unknown block types and empty `thinking` blocks, because skipping them is a common route to `predecessor_missing`, the chain-check failure for a thinking block lost from the middle. It also keeps the empty `thinking` field itself, whose absence draws a 400. The stream parser must retain the `signature_delta`. No filter on `type == "thinking"` runs over stored history, and no retry strips thinking without recording it.

**Rule 4: one key per conversation.** Where the store multiplexes sessions, faulty keying can replay a block from another conversation. Long conversations report that as `foreign_prefix` (kind `unrelated`), while short ones report `multiple` / `system_and_tools_changed`. Either way the repair is in the session keying.